Nadia just received a new key from her administrator at a food-delivery company. Before building anything, she wants one terminal command that shows whether she can see the messages Anthropic has sent to the organization.

A plain call to List Review Notices, in the Claude API's beta Compliance API, is enough. An Admin API key with the `read:compliance_review_cases` scope can call it, so she puts that key in `ANTHROPIC_API_KEY` and runs:

```bash
curl https://api.anthropic.com/v1/compliance/review/notices \
    -H 'anthropic-version: 2026-10-21' \
    -H "Authorization: Bearer $ANTHROPIC_API_KEY"
```

The request is a `GET` with no query parameters, so the defaults apply: up to 20 notices, newest first. A 200 response contains a `data` array and a `next_page` cursor. A notice appears in `data` only if her key can read every case in its `case_ids`.